A CI job maintained by Anders asks an agent to repair lint errors. Sometimes the agent keeps working round after round on a stubborn file, so he wrote a counter in his message loop that aborts the run once it has seen too many messages.

The TypeScript Agent SDK makes that counter unnecessary. The `Options` object for `query()` includes `maxTurns`, a number that sets the maximum agentic turns for the call. Its default is `undefined`, so the value has to be passed explicitly:

```typescript
import { query } from "@anthropic-ai/claude-agent-sdk";

for await (const message of query({
  prompt: "Fix the lint errors in src/",
  options: { maxTurns: 15 },
})) {
  console.log(message);
}
```

This limit is a count of turns. If Anders also wants a limit based on money, that is a different option, `maxBudgetUsd`, which stops the query when the client-side cost estimate reaches a USD value and needs headroom because the estimate can pass it.